**Q: With the Zoom Meeting SDK for Windows, am I right that raw recording has to be started before any video frames show up? Also, what do I look at when auth fails?**

You're right about video. The Windows Meeting SDK skill in the partner-built Zoom plugin says that when no video frames are received, `StartRawRecording()` must be called first. Its raw video example does this through the recording controller before creating the renderer and subscribing:

```cpp
IMeetingRecordingController* recordCtrl = 
    meetingService->GetMeetingRecordingController();
recordCtrl->StartRawRecording();
```

That example also checks that `CanStartRawRecording()` returns `SDKERR_SUCCESS` before making the call. For failed authentication, the skill says to check the JWT token and the error codes, and it points to `troubleshooting/common-issues.md`.